A retired accountant has free evenings and a wish to tinker with building little apps. He has no business plan, and he suspects that app-building platforms are meant only for people with commercial goals.

Lazy AI, a platform that uses Claude to let people build web apps through conversational prompts, describes a wider audience. In Anthropic's case study of the company, Peter Szalontay, Co-Founder & CEO at Lazy AI, said: “We wanted to create a global community where building software is fun and accessible. Whether users want to experiment, create for fun, learn, or—as we ourselves do—use these skills for business, Lazy AI is the perfect playground.”

Szalontay's list names four purposes: experimenting, creating for fun, learning, and business. The accountant's evening tinkering fits the first three, and business use, which Szalontay said the company itself practices, is only one of the four.